While building a transcript viewer for her team, Leila notices that the header never shows the requester's email address, even for colleagues sitting next to her. She suspects a permissions problem with her key.

The cause is the endpoint she reads. The Compliance API serves remote sessions, meaning Cowork sessions that run in Anthropic-managed cloud environments, through a list endpoint for metadata and a messages endpoint for transcripts. The messages endpoint does not resolve email addresses, so `started_by_user.email_address`, the address of the person who initiated an agent-owned session, is always null there.

List remote sessions (`GET /v1/compliance/apps/sessions/remote`) does return the address, provided the user is still a member of an organization the key may read. Leila can take `started_by_user.email_address` from the list entry and match it to the transcript by the session's `id`. For former members the address is null on the list too, and only `started_by_user.id` is set.